Submit, wait, read: batched work on the Claude API follows that sequence in Ruby. First the requests go out together and a batch object with an ID comes back. Next the program checks the batch's state until processing has ended, which can take up to 24 hours. Last, it goes through the result entries. The Claude Ruby SDK calls for these steps are:

1. `client.messages.batches.create(requests: [...])` to submit the Message Batch.
2. `client.messages.batches.retrieve(batch.id).processing_status`, repeated until it equals `:ended`.
3. `client.messages.batches.results_streaming(batch.id)` to read the entries.